A warehouse system lets an agent ask the backend to print shipping labels. After a network drop, the backend rereads the session's past activity, sees the label request again and prints a second label for the same parcel.

With Claude Managed Agents, fetching history through `GET /v1/sessions/{id}/events` is the right way to recover, since the live event stream has no replay. That history also contains tool calls the client has already dealt with, so each one needs two checks before anything runs:

- If the call already has a result in the history, do not start it.
- If the client's own record shows that it started the call, do not start it again.

The remaining calls should be answered. For a custom tool such as the label printer, the answer is a `user.custom_tool_result` event. The second check means the backend has to keep its own record of the calls it has begun.